Every time Anthropic flags a message from a bike-share support bot, an admin signs in on a laptop and copies the text into the team's tracker by hand. The developer wants an unattended service to do the copying, with no person logging in.

On Claude Platform, a workload gets its credential for the beta Safety Cases API through Workload Identity Federation. A Safety Case is the review item from Anthropic that lists the flagged messages. The setup has three parts:

1. In the Claude Console, create a federation rule with the `flagged_messages:read` scope.
2. Match the rule to one exact workload identity, here the copying service.
3. Give the rule's service account the admin role, which it needs as well.

The SDK then takes the token from the federation settings. The token reaches every workspace in the organization.